A veterinary clinic's scheduling assistant asks Claude for open appointment slots. The developer expects a list of times, but the reply names a calendar function and ends, and the calendar is never queried.

This is normal for the Claude API, where the form of a response depends on the kind of tool involved. The clinic's calendar lookup is a client tool, meaning one that the application executes. A response that uses one has `stop_reason` set to `tool_use` and carries one or more `tool_use` blocks, each with an `id`, a `name` and an `input`. The clinic's code has to run the lookup and report the outcome in a `tool_result` block inside a new `user` message.

Server tools behave differently: Claude runs them internally and works the results into its response without an extra step from the application.